**The Kit MCP: An Overview**

Kit is an email marketing service for creators. It appears in the Claude marketplace as the Kit MCP, an integration that links Claude directly to a user's Kit account. The listing names four kinds of work that a creator can do from Claude once the two are connected: analyzing newsletter performance, drafting and scheduling emails, managing subscribers and tags, and building sequences.

According to the listing, the connection supports both asking and acting. A user can put questions to Claude about their audience, their subscribers, their broadcasts and their performance, and can then take action immediately on what they learn. The actions that the listing gives as examples are tagging subscribers, managing segments, drafting and scheduling broadcasts, and enrolling contacts in sequences. It summarizes the arrangement this way: "Your data, your AI tool, your workflow all in your control."

The integration's capabilities are listed as tools, each a named operation on the Kit account. Among those that concern an individual subscriber are three:

- `create_subscriber`
- `add_subscriber_to_form`
- `add_subscriber_to_sequence`

Going by the names, the first makes a new subscriber, the second adds a subscriber to a form, and the third adds a subscriber to a sequence. That last tool lines up with one of the listing's example actions, enrolling contacts in sequences. A creator who has just asked Claude about their subscribers can therefore continue in the same place and ask for one of those people to be added to a form or a sequence in Kit.